# Briefing: Archiving Zoom Recordings with the Zoom Plugin's Guide

This briefing answers four questions from the Recording & Transcription guide, which belongs to the partner-built Zoom plugin for Claude in anthropics/knowledge-work-plugins.

**What can trigger archiving before a recording expires?** The guide gives two triggers. One is the `recording.completed` webhook, an event that Zoom sends to your endpoint; on its arrival the handler downloads at once by calling `archiveRecording(req.body.payload)`. The other is a scheduled job that downloads recordings in a batch.

**How are a user's recordings found for a date range?** The request is `GET https://api.zoom.us/v2/users/me/recordings?from=${from}&to=${to}`, authorized with an `Authorization: Bearer` header. The values of `from` and `to` contain dates without times, made with `toISOString().split('T')[0]`. The list of results is read from `response.data.meetings`.

**Which files might be archived?** Six file types appear in the guide's reference: MP4 (.mp4), M4A (.m4a), CHAT (.txt), TRANSCRIPT (.json), VTT (.vtt) and TIMELINE (.json).

**How does a file reach Amazon S3?** Two AWS packages are involved: `@aws-sdk/client-s3` provides `S3Client`, and `@aws-sdk/lib-storage` provides the `Upload` class. The core of the guide's upload function, whose arguments are `stream` and `key`, is this:

```javascript
const s3 = new S3Client({ region: 'us-east-1' });

const upload = new Upload({
  client: s3,
  params: {
    Bucket: 'zoom-recordings',
    Key: key,
    Body: stream,
    ContentType: 'video/mp4'
  }
});

await upload.done();
```

`Bucket` and `Key` say where the object goes, `Body` is the stream to be stored, and `ContentType` is set to `'video/mp4'`. The function awaits `upload.done()` before it returns.